"Tokenomics on AWS: Control and optimize your Claude spend" is a technical webinar presented by Anthropic and AWS, scheduled for October 21, 2026, from 10:00 to 11:00 AM PT. Its subject is how to optimize the cost of running Claude on AWS. The one-hour session is planned around two before-and-after cost comparisons, one concerning admin setup for Claude products on Amazon Bedrock and the other concerning agents built on the Claude API.